**Message thread helper: `params`, `fork` and `update`**

`params`, `fork` and `update` are members of the SDK helper for message threads, the beta Claude Messages API feature that stores a conversation on the server for a short time. They provide the way to change `system` or `tools`, because the helper refuses a turn that changes either one once the thread has a response. One route starts a new thread from the existing thread's `params`. The other uses `fork` and then applies `update` to the fork before its first turn. Both routes send the whole conversation in a new create request.